The learning-output-style plugin is described in its README as the combination of the unshipped "Learning" output style and the deprecated "Explanatory" output style. On how the plugin delivers its instructions, the README says: "This SessionStart hook pattern is roughly equivalent to CLAUDE.md, but it is more flexible and allows for distribution through plugins." The plugin is in Anthropic's `claude-plugins-official` repository.